# Troubleshooting: a Claude Code plugin download is missing its authentication headers

A plugin marketplace can authenticate `archive` downloads with fixed `headers` or with a `headersHelper`, a command whose printed JSON object Claude Code sends as HTTP headers (v2.1.238 or later). When the headers don't reach your registry, check these causes.

**No request arrives at all.** The helper probably failed. Claude Code abandons the fetch or download that the command was run for when the command exits non-zero, takes longer than 10 seconds, or prints something other than a JSON object of string values.

**Only the fixed headers arrive for a marketplace added by URL.** Look at the scheme. A `headersHelper` on a marketplace `url` source doesn't run unless the marketplace URL begins with `https://`. Requests then carry the contents of that `url` source's `headers` field and nothing from the command.

**The first request is authenticated and the second one isn't.** The download was probably redirected away from the archive URL's origin, meaning its scheme, host, and port. A request redirected off that origin gets neither `headers` values nor command output, whether they were set on the marketplace `url` source or on the plugin entry.

**The helper is declared in a directory added with `--add-dir`.** Claude Code ignores a command in that directory's settings, both on a `url` source and on an inline plugin entry (a plugin entry written in a settings file). It sends only the `headers` from that file.

**The machine has managed settings.** `disableCommandPluginSources` set to `true` blocks `headersHelper` commands. `allowManagedHooksOnly` blocks them as well, unless `disableCommandPluginSources` is explicitly `false`. A marketplace that the managed settings declare themselves is exempt from both blocks, and its command still runs.